**Letting Anthropic reach a bucket under domain-restricted sharing**

If your Google Cloud organization permits IAM grants only to its own members (domain-restricted sharing), the setup file for an Enterprise Frontier Safeguards bucket can't grant Anthropic access until you allow specific outside accounts. For this beta Claude Platform feature, seven of them belong to Anthropic, and every address ends in `@anthropic-storage-us.iam.gserviceaccount.com`. The names before that suffix are `anthropic-efs-review`, `anthropic-efs-transcripts`, `anthropic-efs-verify`, `anthropic-efs-media-erasure`, `anthropic-efs-maintenance`, `anthropic-efs-read` and `anthropic-efs-ingest`. The project's Cloud Storage service agent has to be allowed too.